# Questions about running a git plugin marketplace for Claude Desktop on 3P

**How do devices authenticate to the repository?**
Through the entry's `credentialKind`. The default, `"anonymous"`, sends nothing and fits a host without sign-in. `"userGit"` uses the credential in each user's git credential helper, for cases where users have read access through their own accounts. `"credentialHelper"` sends the output of a script that you supply. The fourth value, `"inferenceCredential"`, is meant for a `url` marketplace on your gateway or bootstrap server and reuses that server's existing credential.

**How do I ship a new plugin version?**
Push to the branch, or move the tag. When the marketplace is pinned, meaning `ref` holds a full commit SHA, also change `ref` to the new commit's SHA and deploy the configuration.

**A user's edits to a plugin file vanished after a release that touched a different plugin. Why?**
An update can replace the folders of all of the marketplace's plugins on the device. User changes in those folders are lost, and so is anything a plugin saved in its own folder. Design plugins to store data elsewhere, the user's home folder being one option.

**Can I pull one plugin and keep the rest?**
Yes, in Claude Desktop 19.28495.1 or later. Remove the plugin from `marketplace.json`. After a device fetches the new file, sessions in the Claude tab no longer load the plugin, and listing it again brings it back. A plugin that you removed earlier stops loading at the point when the device updates to that version.

**How do I remove the whole marketplace?**
Delete its entry from `allowedPluginMarketplaces`. The next sync unregisters the marketplace and uninstalls its plugins.